**Q: When a Claude Managed Agents session runs into its budget, do all the agents freeze together? And whose model price is used for the total?**

They don't stop in lockstep. As the cap is reached, each thread pauses independently.

The cap itself is shared, though. A session budget is one limit covering every thread in the session, not an allowance per agent. Its amount is given in cents, so "500" means $5 for all threads combined.

Pricing follows each thread separately: a thread's cost is calculated at the model that actually served that thread. If one thread is served by `claude-opus-5-6` and another by `claude-haiku-5-5`, each is priced at its own model, and both costs draw from the same cap. This applies to Managed Agents in beta, header `managed-agents-2026-04-01`.